**Keeping a dashboard label accurate after a model change**

Marcus runs a support-tooling team whose dashboard shows a label for how each agent session approves tool calls. He stores that label in a variable when the session starts, and it turns stale whenever an operator picks a different model.

The Claude Agent SDK reports this change itself. A session in auto mode (`auto`), where a classifier model reviews actions before they run, drops to `default` mode when `set_model()`, `setModel()`, or `applyFlagSettings()` switches it to a model that auto mode doesn't support. The application then sees a `system` message with subtype `status` and `permissionMode` set to `"default"`.

Marcus can watch for that message and update the label when it arrives, in place of trusting the value he saved at startup. The change to `default` mode after those calls requires Claude Code v2.1.299 or later.